`interleaved-thinking-2025-05-14` is the beta header for interleaved thinking, the Claude Platform feature that lets Claude reason between tool calls. Claude Opus 4.5 and Claude Haiku 4.5 need this beta, and they need extended thinking alongside it. Extended thinking is deprecated. The two-part requirement for these models is the same on every platform that supports the feature, from the Claude API to Microsoft Foundry.